**Glossary: integration terms for Claude ticket routing**

These terms come up when a script that uses Claude to classify customer support tickets is connected to a live ticketing system.

**Ticket routing.** Working out the intent of a support ticket and then routing the ticket on that basis. The Claude-based script supplies the intent classification.

**Support ticket system.** The system that your support team already uses for its tickets. Zendesk is one example.

**Routing service.** The service that wraps your Claude-based script. Tickets reach it in one of two ways, push-based or pull-based.

**Push-based integration.** An arrangement in which the support ticket system triggers your code. With Zendesk as the example, Zendesk sends a webhook event to your routing service, and the service classifies the ticket's intent and routes the ticket.

**Webhook event.** The message from the support ticket system that sets a push-based routing service to work.

**Public endpoint.** The place where a push-based routing service receives webhook events. Exposing one is a requirement of the push-based approach.

**Pull-based integration.** An arrangement in which your own code fetches the latest tickets on a given schedule and routes them then.

**Pull time.** The moment at which a pull-based router fetches tickets, which is also the moment at which it routes them.

**Pull frequency.** How often the schedule of a pull-based router runs.

To keep the two integration terms apart, ask which side makes the first move. The name "push" describes the ticket system sending an event toward your code, so the ticket system starts the work. The name "pull" describes your code going to get tickets, so your code and its schedule start the work.